In staging, a platform engineer is trying to narrow an agent's network rules to what its sessions actually used, but the narrowing command refuses. Earlier that day one sandbox failed to start.

That failure can explain it. His team uses the openshell-policy reference in Anthropic's claude-quickstarts repository, where `shrink` helps turn observed use into a diff of a profile's `policy.yaml` for a person to read and merge. The reference records a dispatch before the sandbox exists. If `sandbox create` then fails, there is a dispatch for a session that left no records, and `shrink` refuses for the whole window.

The reference's ARCHITECTURE.md lists this among its open points. It says the `reverify` entry, which is written after a create, is the better sign that a session really started.